**Worked example: from one CSV to a model, a memo and a slide deck**

Suppose an analyst has a quarter's sales figures in a CSV file and needs three deliverables. Claude's code execution and file creation feature, offered on all Claude plans (Free, Pro, Max, Ultra, Team and Enterprise), can chain several format conversions in one chat.

She uploads the CSV and writes:

```
Build a financial model in Excel from this CSV, write a memo summarizing it,
and generate a PowerPoint to share the results.
```

For the first deliverable, Claude produces an .xlsx spreadsheet with working formulas, formatting and charts. The memo can be a .docx Word document, and the deck is a .pptx presentation. PDF is the fourth format that Claude creates, so she could also ask for a formatted PDF report with charts and insights drawn from the same data.

Her earlier planning documents sit in a Claude project. Project files are accessible through Claude's computing environment while remaining in context, so she can ask Claude to refer to them while it builds the new files.

Single conversions work the same way. If a colleague sends her a Word file, one line is enough:

```
Convert this Word document to a presentation.
```

In the other direction, she can turn a spreadsheet into prose:

```
Explain this Excel spreadsheet in a Word report with commentary.
```

Once she has reviewed the results and asked for any refinements, she downloads each file from the conversation or saves it directly to Google Drive. Creating files uses more of her plan's usage limit than a normal chat with Claude does.